`SubagentStart` and `SubagentStop` hooks have a restriction with `web-fetch`, the subagent built into Claude Code that reads web pages for Claude. Only the hooks defined in managed settings run for this subagent. In any other settings file, use a `PreToolUse` or `PostToolUse` hook that matches `WebFetch`, since those hooks apply to the pages the subagent fetches.